**Who should check signatures and claims in an MCP server?**

Checking a token's signature, validating its claims, and deciding whether a request is authorized are tasks that an OAuth-protected Model Context Protocol (MCP) server should hand to well-tested libraries. Coding these checks by hand counts as a common pitfall for a server that accepts access tokens from an authorization server. The rule for MCP server authors is to avoid writing their own token validation.